Claude in Microsoft Foundry is billed on a single consolidated invoice, according to Anthropic's general availability announcement. For eligible customers who have a Microsoft Enterprise Agreement, Claude usage also draws down a Microsoft Azure commitment. That drawdown is conditional, since Anthropic stated it only for customers who are eligible and hold such an agreement.